At a publishing house, Marguerite created an app entry with a vendor so that editors could log in from Claude Desktop. She entered only its ID, but the vendor turns away every token request that arrives without the app's secret.

When the identity provider (the vendor's OAuth service) requires a registered client and rejects token requests lacking the client secret, the Claude Desktop managed MCP server still uses **Bring your own client** in its **OAuth** menu, with more fields. Marguerite registers an OAuth client with redirect URI `http://127.0.0.1:53280/callback` and takes its secret. In the Enterprise Admin Console she fills in:

* **Client ID**
* **Authorization server**
* the secret, through either **Client secret** or **Client secret helper script**, not both

The console stores a **Client secret** value only for a Google Desktop app client, so any other provider's secret goes through the helper script.